Hiro looks after the servers at a tutoring company and has inherited the service that hears from Zoom. He asks three things: which notifications it acts on, how to tell that it is alive, and what it does when told to stop.

The service follows the production webhook server example in the Zoom plugin (anthropics/knowledge-work-plugins). Its async `handleEvent` function uses a `switch` to route `meeting.started`, `meeting.ended` and `recording.completed` to their own handlers. Any other event is logged as unhandled, and more cases can be added as needed. A `GET /health` endpoint returns `{ status: 'ok', timestamp }`, and the process exits with code 0 on `SIGTERM`, the termination signal.

```javascript
app.get('/health', (req, res) => {
  res.status(200).json({ status: 'ok', timestamp: new Date().toISOString() });
});

process.on('SIGTERM', () => {
  console.log('SIGTERM received, shutting down gracefully');
  process.exit(0);
});
```